# Letter to a new teammate: your first async tool on the Claude API

Hi Priya,

You asked whether the invoice agent's `reconcile_ledger` tool suits async tools on the Claude API. It does: it's a custom tool, it runs for minutes, and the agent is silent every time Claude calls it. With async tools we reply at once and supply the real result later. Confirm that our model supports async tools and that the SDK is on its latest version. We already have our own tool loop, which is required. Also check the other features that we use, since some are limited or unavailable with async tools.

Your first decision is when to send a *running result*, a `tool_result` with `"status": "running"`. You can send one on every call, send one only if reconciliation is unfinished after a few seconds, or expose an input like `run_in_background` so that Claude chooses. Small ledgers finish quickly, so I'd take the second option.

Keep that first reply brief:

```json
{
  "type": "tool_result",
  "tool_use_id": "toolu_01",
  "content": "Started job 58. Reconciliation is still running.",
  "status": "running"
}
```

It states that the work is ongoing and gives the job ID, which Claude needs because `cancel_job` accepts one. Don't paste in vendors' memo lines, since we don't control that text. Avoid anything like "ledger balanced so far", because wording that resembles a final outcome can lead Claude to treat the call as done.

The part that needs the most care is `pay_vendor`. Blocking used to guarantee that reconciliation came back before Claude could act again. With an async call running, Claude can request a payment before the check has passed. Make our handler for `pay_vendor` refuse to pay until our own records show a passed reconciliation.

Best,
Tomás